**Q: Whenever I build a panel-per-category grid in matplotlib, the edge cases bite me: a single category, more categories than colors, blank panels at the end. How does Anthropic's data-visualization skill deal with those?**

The small-multiples code in that skill, part of the Data Analyst plugin in anthropics/knowledge-work-plugins, covers all three. It uses `axes.flatten()` when there is more than one category and `[axes]` otherwise. Colors cycle through the palette with a modulo index. Leftover subplots are hidden with `set_visible(False)`, and `fig.suptitle` adds an overall title at `y=1.02`. Here `categories` holds the unique categories and `n_cats` is their count:

```python
PALETTE_CATEGORICAL = ['#4C72B0', '#DD8452', '#55A868', '#C44E52', '#8172B3', '#937860']

axes = axes.flatten() if n_cats > 1 else [axes]

for i, cat in enumerate(categories):
    ax = axes[i]
    subset = df[df['category'] == cat]
    ax.plot(subset['date'], subset['value'], color=PALETTE_CATEGORICAL[i % len(PALETTE_CATEGORICAL)])
    ax.set_title(cat, fontsize=12)

# Hide empty subplots
for j in range(i+1, len(axes)):
    axes[j].set_visible(False)

fig.suptitle('Trends by Category', fontsize=14, fontweight='bold', y=1.02)
```